After a person pushes to the branch of a bot's pull request, Claude Code's PR Steward may not start there. It holds back when GitHub doesn't let it determine that the bot either created the branch or made the latest push. A `@claude steward` comment starts it, so send that command only when you're willing to have PR Steward add commits to the same branch. This situation produces the comment `PR Steward didn't start: it pushes commits to a pull request's branch`.